Curiosity drove a screenwriting-tool founder to spend an evening asking Claude Fable 5.1 on claude.ai to recite its hidden instructions. She pasted fragments into a note, compared them with a version someone had posted on a forum, and could not tell which text was real. She wanted a trustworthy example to study before drafting instructions for her own script-feedback feature.

The detective work was unnecessary, since Anthropic publishes that text. The system prompt for Claude Fable 5.1 is available at https://platform.claude.com/docs/en/release-notes/system-prompts/claude-fable-5-1, and it is the prompt that this model uses on claude.ai and in the Claude apps.

She should read it with that scope in mind: it is the prompt for those Anthropic products and for this model version. For advice on writing her own prompts, Claude Platform has a separate guide, "Prompting Claude Fable 5.1," aimed at long-horizon and agentic work.